What retention covers a Claude tool call that is still marked `status: "running"`? The answer depends on where the conversation lives. Async tools on the Messages API are eligible for zero data retention, with restrictions for Covered Models, and they store nothing of their own outside a thread. Once the conversation is on a thread, everything in it, pending tool calls included, follows that thread's retention. The feature that brings this change is message threads, which lack zero data retention eligibility.